Returning from a long leave, a grant writer named Oliver looks for the Claude conversation that held his funding proposal outline. It is missing, and he asks his administrator to restore it from a trash folder or backup.

The administrator cannot bring it back. Oliver's nonprofit is on a Claude Enterprise plan with a custom retention period, which limits how long Claude stores chats and projects after their last activity. Data past that period is permanently deleted and cannot be recovered. For a chat, the period runs from the last message, and artifacts in the chat are deleted with it. What the organization can do is consult the audit logs, which automatically track retention-related actions, including data deletion events and changes to retention settings.